Match previews for a rugby statistics site are written by agents, and the company has negotiated discounts on its Claude usage. The developer picked each job's spending limit by averaging last month's invoice, and now jobs pause before they finish.

The limit is a session budget in Claude Managed Agents (beta), and it is measured against list cost. List cost is the running dollar total of everything the session consumes, priced continuously at public list rates. The contracted price plays no part in that comparison. A session reaches its cap when the list-price total does, so the billed spend for a discounted organization might be lower than the cap.

An invoice is therefore the wrong yardstick for this developer. The `list_cost` that sessions report is the figure to study when choosing the next `max_list_cost`, the field that holds the cap in US cents.